A code restore in Claude Code can end with nothing put back. If you run `/rewind` to return your code to a checkpoint, at least one file fails, and not a single file gets restored, Claude Code reports an error that opens with `Failed to restore the code:` and continues with `No files were restored: 1 file failed (backup missing, or the file could not be updated)`. When the same message adds `N paths were skipped for link safety`, those paths belong to the separate case covered by the `Restored the code, but skipped N files` warning.